**Stakeholder says "shorter is better, but not at the cost of completeness." How do I turn that into something an eval can grade?** It's for release notes written by our Claude app.

Treat it as a tradeoff, because that's what the sentence describes, and have the eval report a continuous measure in preference to a hard pass/fail cutoff. A binary grade throws away the tradeoff's shape: notes that barely miss a length limit and notes that run far past it both show up as "fail", and you can't see how brevity moves against completeness. A continuous score keeps that information. If a threshold turns out to be needed, you can always apply one to the recorded scores later.